`Start-Process` in PowerShell and `start` in `cmd.exe` both open a Claude Code deep link on Windows by passing the `claude-cli://` URL to the registered handler. The PowerShell form takes the URL directly:

```powershell
Start-Process "claude-cli://open?repo=acme/payments&q=review%20open%20PRs"
```

The `cmd.exe` form needs one more argument. Because `start` reads its first quoted argument as a window title, an empty title has to come ahead of the URL:

```cmd
start "" "claude-cli://open?repo=acme/payments&q=review%20open%20PRs"
```